Claude Code's model configuration capability variables, such as `ANTHROPIC_DEFAULT_OPUS_MODEL_SUPPORTED_CAPABILITIES` and its Sonnet and Haiku counterparts, declare what a pinned model supports. They take effect only in provider configurations, for example those selected with `CLAUDE_CODE_USE_BEDROCK` or `CLAUDE_CODE_USE_VERTEX`. They don't apply when Claude Code reaches an LLM gateway, an organization's proxy to the model provider, through `ANTHROPIC_BASE_URL`.